Ravi's team asks an internal web service for approval whenever someone changes models in a Claude Code session. One afternoon the service hangs and model changes stop going through, while other checks calling the same stalled service seem to have no effect at all.

Both symptoms match how Claude Code handles hook timeouts. When a command, HTTP or MCP tool hook runs past its timeout, Claude Code cancels it and throws away its output. The exception is a command hook running in the background with `async: true`.

On most events, a hook that timed out renders no decision, which explains the silent checks. `PreModelSwitch`, the event that runs before a requested model switch, differs: a hook canceled at its timeout blocks the switch. That event defaults to 30 seconds, and Ravi can change the limit through the hook's `timeout` field.